A physics lecturer has three notebooks of handwritten derivations. Every semester she photocopies them, and every semester students complain that they cannot tell her subscripts from her exponents. She has considered typing everything up, but entering each equation by hand would take time she doesn't have.

Claude can do the typesetting for her. The Claude Academy use case "Create custom course materials" shows educators how to turn handwritten equations and notes into formatted LaTeX documents without typesetting them manually. LaTeX is a typesetting system for documents with mathematical notation. She describes the materials she wants, uploads photos of the notebook pages to a Claude chat, and receives a complete LaTeX document ready to print as a PDF. Follow-up prompts in the same conversation can refine the design or add matching practice problems.